A translation agency's lone operations developer is drafting a recurring reminder, "renew proxy cert", for the deployment that lets Claude use the agency's terminology database. Whether the reminder belongs on the calendar depends on the certificate option chosen for the MCP tunnel in Claude Enterprise.

The certificate in question is the server certificate for the proxy in the tunnel stack, the software deployed for the tunnel. With a setup token, the stack's setup component issues and renews it. The same is true under "your own CA", where you supply only the certificate authority (CA). In both cases the reminder can go.

Under "your own server certificate", the developer keeps it: you issue that certificate, check it and renew it.

A separate reminder is needed in every case. The CA also expires, and replacing it in time is your task under all three options.